**Do not strike it from the directory yet**

A coffee roaster's intranet lists the company's Claude projects with their collaborators. The sync job hides any project whose lookup fails, and the sourcing team complains that a project they use daily has disappeared from the page.

The job received this 404 `not_found_error` from the Claude Compliance API:

```text
No project is found with the provided id.
```

The project detail, attachments and collaborators endpoints return it when the project ID does not exist or was deleted. It is not proof of deletion, though. The API doesn't return every project in the new projects experience, so a project that still exists can produce the same error.

The job should mark the entry as unreadable and reconcile it against recent `claude_project_created` or `claude_project_deleted` activities in the Activity Feed, the API's record of events, before treating the project as removed.